**Troubleshooting: `skill_display_name` is null in Get Skill Usage results**

*Applies to:* `GET /v1/organizations/analytics/skills` in the Claude API (Claude Enterprise plan, API key with the `read:analytics` scope).

*Symptom:* A report shows an unreadable identifier or a blank where a skill's name should be.

*Background:* `skill_name` is the name of the skill, but for user and organization skill types and for plugin-delivered skills it can be an opaque skill id. For such rows, `skill_display_name` supplies a human-readable name when one can be given. Organization-shared skills resolve, and so do skills delivered by the organization's own plugins, meaning its plugin marketplaces and its library.

*Causes to check:*

1. `skill_name` is already a display name. The display field is null, so show `skill_name`.
2. The skill is a member's own skill, either private or from a personal plugin. These names are not disclosed to analytics-key holders. One exception exists: if the owner used the skill from Claude Code or Cowork in the requested period, the field shows the name that client reported at the time.
3. The skill comes from an Anthropic-provided plugin. Those names are not resolved.
4. The organization skill or plugin has a name that can no longer be found, for example because it has since been deleted.
5. Display-name resolution is not enabled for the organization.

*Two results that look wrong but are expected:* Plugin skills appear in `skill_display_name` without their 'plugin:' prefix, so a search of that field for the prefixed form will miss them. A row labeled 'Unknown skill' is the literal 'unknown' bucket, which always receives that fixed label.